**Q: We run several replicas of our authless MCP server. I assume an in-process token bucket won't enforce a limit across all of them?**

That assumption is right. The abuse-protection reference in the `build-mcp-app` skill of Anthropic's `mcp-server-dev` plugin describes its tiered token bucket, which has a shared pool for Anthropic's IP ranges and per-IP buckets for other clients, as a "per-replica backstop". It limits traffic within one replica only. The reference says cross-replica enforcement belongs at the edge, meaning the layer in front of your servers, and names Cloudflare and Cloud Armor. Putting that enforcement at the edge keeps the containers stateless.